The internal wiki at a furniture manufacturer lists the model proxy as `llm-gateway.example.com` and says that it takes Amazon Bedrock's InvokeModel requests. A developer setting up a parts-ordering agent on a self-hosted Claude Managed Agents server has typed only the hostname into the settings and is unsure how one address can serve two models.

With `format: bedrock-invoke`, `inference.gateway.url` is the gateway's model route, and the placeholder `{model}` marks where the model ID goes:

```yaml
inference:
  provider: gateway
  gateway:
    url: "https://llm-gateway.example.com/v1/model/{model}/invoke"
    format: bedrock-invoke
    model_map:
      claude-opus-5-6: "us.anthropic.claude-opus-5-6"
      claude-sonnet-5: "us.anthropic.claude-sonnet-5"
```

Two rules apply to the URL in this format: it must be `https://`, and it must end in `/invoke`. A bare hostname or a plain `http://` address doesn't meet them. The `model_map` entries supply the IDs that the gateway expects for the two models.